**Giving a CI smoke test its Claude Code credentials**

A script that creates sessions in a Claude Code self-hosted environment and checks Claude's replies needs a claude.ai OAuth token on the machine where it runs. On a CI host that persists between jobs, set aside a user account dedicated to automation and sign in with it by hand on that same machine. One interactive sign-in lasts until the 30-day refresh-grant cap calls for another. The command that does it is `claude auth login`. Self-hosted environments are available in public beta to Team and Enterprise plans.